**Q: Our CRM shows a healthy pipeline. Does marketing-monday count those deal values as revenue, and will it guess at which campaign drove sales?**

It is told to do neither. The marketing-monday skill in Anthropic's Small Business plugin instructs Claude not to report CRM forecast value as revenue, on the principle that "Deal values are hopes; invoices are facts." A forecast amount attached to a deal in your customer relationship management system therefore stays out of the revenue figure. The skill also forbids inventing attribution, meaning the credit given to a channel or campaign for a result, and forbids inventing a competitor move. The reason it gives for both is that such claims get repeated to other people.